**Q: We run our own proxy between the Claude apps gateway and our model provider, and it expects a fixed header on the traffic it receives. Is there any way to make the gateway send one?**

There is. Claude Code 2.1.277 (September 18, 2026) added an optional `headers:` map on Claude apps gateway upstreams. Add the map to the upstream that goes through your proxy, and list the headers there. Its purpose is to send static headers to a proxy you run in front of a provider.

The headers are static, so the map suits fixed values like the one your proxy expects. Because `headers:` is optional, upstreams that need no extra headers can leave it out.